**Questions and answers about the v0 listing in the Claude marketplace**

*What is listed under the name "v0"?*
The entry is v0 MCP, an MCP server, meaning a server that makes named tools available to an AI application. It gives access to v0, the AI app builder made by Vercel.

*Is it an official server?*
Yes. The listing calls it Vercel's official MCP server for its AI app builder.

*What tagline does the entry carry?*
The tagline reads "Build Full-Stack Web Apps with AI".

*What does the listing say a user can do with it?*
Its description reads: "Import designs, start and manage chats, send prompts, and get live previews of generated apps—all in one place."

*How many tools does the server provide?*
It provides eight tools. They are `createChat`, `getChat`, `getPreview`, `import-claude-design-from-url`, `listChats`, `listMessages`, `resolveTask` and `sendChatMessage`.

*Which tool name refers to designs?*
Only `import-claude-design-from-url` does, and importing designs is the first capability that the description mentions.

*Which tool name refers to previews?*
That is `getPreview`. Live previews of generated apps are the last of the four capabilities in the description.

*How does a user add it?*
The marketplace page has a link labeled "Add to Claude", which opens in a new tab.